**What should my system prompt say so Claude stops mixing up the code execution sandbox and my local shell tool?**

Cover four points: state isn't shared, what the sandbox is for, what your client tools are for, and how results move between them. On the Claude API, `code_execution` runs in Anthropic's container, and client-provided tools such as bash run in your environment. This wording covers all four:

```text
When multiple code execution environments are available, be aware that:
- Variables, files, and state do NOT persist between different execution environments
- Use the code_execution tool for general-purpose computation in Anthropic's sandboxed environment
- Use client-provided execution tools (e.g., bash) when you need access to the user's local system, files, or data
- If you need to pass results between environments, explicitly include outputs in subsequent tool calls rather than assuming shared state
```

The final line tells Claude to carry outputs across in its later tool calls.